Two colleagues at an architecture firm, Tomás and Wen, both try to link their accounts for Claude Tag, the Claude agent in Slack. Both land on a claude.ai page titled **Can't access this organization**. Their fixes differ, and the address after **Signed in as** decides which fix applies.

Tomás sees his personal address there. He selects **Sign in with a different account** on that page, signs in with his work claude.ai account, and then selects **Connect Claude account** in Slack again.

Wen already sees her work address, so switching accounts won't help her. She asks her Claude admin to check that she is a member of the organization, then selects **Connect Claude account** again. The Claude admin is whoever manages the organization's Claude account at claude.ai, which is often a different person from the Slack administrator.